**Since I moved from a single Claude Code session to a project, I'm running out of usage on Pro much faster. Why is that?**

That's expected: a project (public beta) reaches usage limits sooner than a single session, especially on a Pro plan. In a project, Claude coordinates your tasks from one conversation and starts a thread for each, and three things draw on your plan:

* **Running threads**: every thread is a full session, and several can run at once.
* **The project conversation**: Claude spends tokens of its own reading what threads report and deciding what to do next.
* **Threads watching a pull request**: an idle one uses your plan again when CI fails or a review comment arrives.

**Usage** in **Project settings** shows token use by thread.